Message Batches is an exception to the usual outcome of the Claude Opus 5.6 prefix check. That check verifies that `system`, `tools`, and messages before a resent thinking block haven't changed, and an ordinary Messages API request that fails it returns a 400 error by default. A batch item that fails receives no error by default. The Claude API can instead remove the thinking blocks that failed the check.